A comparison or procedure that arrives as unbroken prose, when it would be clearer with some structure, may be the result of heavy anti-Markdown rules. Such rules, like the long `<avoid_excessive_markdown_and_bullet_points>` sample that limits lists and emphasis, press on a model that may not need them. If the model is Claude Fable 5.1, which formats sparingly without being told, drop the block or keep only a shorter rule about formatting.